An engineering-document search vendor has two records for one client: a project in Amazon Bedrock and an approved profile at Anthropic. Only a spreadsheet row says they belong together, and Anthropic can't see the spreadsheet.

Enterprise Frontier Safeguards (EFS), which keeps retained Claude prompts and responses in customer-controlled storage, needs a real link between the project and the user profile that identifies the end customer. A beta endpoint creates it:

```text
POST /v1/user_profiles/{profile_id}/providers/aws/bedrock_workspaces
anthropic-beta: user-profiles-bedrock-workspaces-2026-10-21
```

The profile's ID goes in the path, and the body has two fields:

* `workspace_arn`: the project's ARN, exactly as AWS returned it
* `application_token`: a new application token that AWS issued for the project, valid for about an hour

The credential making the call must belong to an Organization Admin. When the link succeeds, the response has an ID starting with `bewo_`.